A cell reading `310 (0.6×) (down)` tells the reader of a Claude eval hill-climb that output tokens fell to about 0.6 of the round 0 baseline. Ratios like this appear after the baseline row for out toks, tool calls and `$/run`, and only some cells get the `(up)` or `(down)` marker. The remaining columns are round, change (one line), test, train, s/turn and spend. Together these nine columns form the status table of the `/claude-api hillclimb` loop.